A departure from the practice-level playbook that holds for a single matter, for example "LoL cap: client requires 24 months, not house standard 12.", is recorded under Matter-specific overrides. That heading sits among five others, for parties, matter type, key facts, related matters and notes on confidentiality. Above them are fields for slug, opened date, status and confidentiality, and at the very top a work-product header that the plugin config varies by role. This layout is the `matter.md` template of the `matter-workspace` skill, in the litigation-legal plugin of Anthropic's claude-for-legal repository.